**Would another cloud give Haiku 4.5 the compaction edit?**

*We call Claude Haiku 4.5 directly through the Messages API. If I can't use `compact_20260112` with it on one provider, is there another where I can?*

Changing providers won't help. No platform lists Claude Haiku 4.5 for the `compact_20260112` edit, which is how the Messages API turns on threshold compaction (beta summarization at a token trigger).

You have two routes. To stay on the Messages API, move to Claude Haiku 5.5, the Haiku model listed for threshold compaction there. To stay on Claude Haiku 4.5, run it in Managed Agents, the only place it gets compaction. There compaction is always on, in beta, and Claude Haiku 4.5 is listed on the Claude API, Claude Platform on AWS, and Claude Models on Google Cloud (Anthropic managed).